**Q: What should my bootstrap endpoint return to label a user's Claude for M365 spans? I assumed a nested JSON object of attributes.**

A nested object is the wrong shape. The value of `otlp_resource_attributes` must be a JSON string, not an object or an array, and it holds comma-separated `key=value` pairs. This response points the add-in at an OpenTelemetry collector and labels one user's spans with that user's ID and team:

```json
{
  "otlp_endpoint": "https://otel-collector.example.com",
  "otlp_resource_attributes": "enduser.id=alice@example.com,team.name=platform"
}
```

In a bootstrap response the add-in uses each value as written, with no percent-decoding. It ignores the key when users sign in with a Claude account.